Keep `delete:compliance_user_data` on a Compliance Access Key of its own. In Claude's Compliance API, this scope permanently removes user chats, files, projects, and code artifacts. A workflow that both reads and deletes should therefore use two keys with separate scopes, so that a leak of the read key cannot lead to deleted data. An eDiscovery tool that reads chats and files but never deletes them does not need the scope at all.